**The Claude Tag API: what it manages and who can use it**

Claude Tag is a product of claude.ai. It has no connection to the Claude Console, and none to Claude Platform organizations, workspaces, or API usage. The Claude Tag API is the programmatic way to manage Claude Tag in Slack. It is in beta, and only Claude Enterprise organizations can use it.

Access begins in claude.ai as well. The credential is an Enterprise Admin API key, which the organization's primary owner creates under **Organization settings > API** (https://claude.ai/admin-settings/api-access). Keys made in the Claude Console do not work with this API.

Two scopes, meaning permissions attached to the key, open the endpoints. A key can hold either or both:

- `read:claude_tag` covers all of the `GET` endpoints.
- `write:claude_tag` covers all of the `POST` and `DELETE` endpoints.

Any other scope on the key contributes nothing here.

From a terminal, the `ant` CLI reaches the endpoints under `ant beta:organization:claude-tag`. The CLI, like the SDK, supplies the `anthropic-version` and `anthropic-beta` headers itself.

The API does not cover the whole product. Several jobs are still done by a person in claude.ai, among them:

- Connecting a Slack workspace or Enterprise Grid, or disconnecting one
- Editing the organization's Slack defaults, found on the **Slack** page in Claude Tag settings
- Deleting a Claude Tag Bundle, the resource that is attached to channels or workspaces
- Managing spend limits for Claude Tag
- Changing any setting outside the six that the API exposes

That list gives examples and is not exhaustive, so a rollout plan should expect manual steps in claude.ai alongside the scripted ones.